Claude Code and Cowork through Microsoft Foundry aren't HIPAA Eligible Services, and enabling the HIPAA configuration does not make them eligible. In Claude Desktop on third-party (3P), the mode that runs Claude Desktop against an organization's chosen inference provider, protected health information (PHI) must therefore stay out of Code and Cowork sessions that use Microsoft Foundry. The restriction covers messages sent from the home screen too, since Unified Claude, on by default, starts a Cowork session for each of them.